**Q: I assume the daily-brief quickstart keeps my Slack and GitHub tokens in `vault.yaml`. Correct?**

No. In the daily-brief Managed Agents quickstart (anthropics/claude-quickstarts), `agents/daily-brief/vault.yaml` is only the container for those credentials. The script `agents/setup.sh` applies all the resource files, then adds the credentials and attaches the vault.

Besides `agent.md` and `deployment.md`, the other resource files in `agents/daily-brief/` are `environment.yaml`, which is the sandbox's network allowlist, and `memory_store_*.yaml`, which define two stores: your preferences, read-only to the agent, and the agent's own state. When `ant apply` creates the resources, it writes their IDs to `claude-lock.json`, a file that is git-ignored in this quickstart.